**Printing Anthropic SDK spans to the console in TypeScript**

*Smallest OpenTelemetry setup to just see spans from the Anthropic TypeScript SDK in my terminal?*

Build a `TracerProvider` with one span processor. Use a `SimpleSpanProcessor` whose exporter is a `ConsoleSpanExporter`, which prints each span to the console. All three classes come from `@opentelemetry/sdk-trace`.

```typescript
import { trace } from "@opentelemetry/api";
import {
  ConsoleSpanExporter,
  SimpleSpanProcessor,
  TracerProvider,
} from "@opentelemetry/sdk-trace";

const provider = new TracerProvider({
  spanProcessors: [new SimpleSpanProcessor({ exporter: new ConsoleSpanExporter() })],
});
trace.setGlobalTracerProvider(provider);
```

Note the shapes: `spanProcessors` is an array, and the exporter is passed inside an object as `{ exporter: ... }`. The last line makes the provider global. Run it before the first Anthropic SDK call that you want to see printed.